The `inferenceBedrockSso*` keys are a group of four configuration keys that turn on in-app AWS sign-in for Claude Desktop on 3P with Amazon Bedrock. In-app AWS sign-in lets users authenticate through AWS IAM Identity Center from inside the app, with no AWS CLI required. Once an administrator has set all four keys, the app greets users with a **Sign in with AWS** page at first launch. Setting only some of them is not enough, because an incomplete group leaves in-app sign-in disabled.